Remote coding agents were the focus of recent product work at Cursor, the AI coding platform, when co-founder Michael Truell spoke with Anthropic. These agents can run for long periods of time and then come back to show their work with a video of what they have run and tested. Truell said the work "is enabled by the computer use capabilities coming out of new Claude model releases."